Responding to a leak is the procedure for a Claude Enterprise MCP tunnel when a single kind of token, connect or setup, could be exposed. Responding to a compromise is the procedure for three cases: both tokens, a private key (your certificate authority's or your server certificate's), or the account of an Owner or Primary Owner. The trigger is possible exposure, so pick the response by what could have been exposed.